**Q: If Claude for Manufacturing spots bad records in our plant data, does it go ahead and fix them?**

Not on its own. Claude for Manufacturing, Anthropic's plugin of skills for plant work in the `claude-plugins-official` repository, states the rule as "Nothing is applied without a yes." A correction to your data goes through three stages: it is proposed, it is shown to you, and it is applied only once you approve it. The plugin's README also treats coding a fix and applying it as two separate decisions, so a fix having been coded does not mean it has been applied. This matches the plugin's general promise that every skill that would change something pauses first, and that nothing is applied, sent, or written to your systems without your say-so.